# Self-test: adaptive thinking on Claude Platform

Adaptive thinking means that Claude determines, request by request, whether to think and how much. Answer each question before reading on.

**1. A teammate wants to fix thinking at a set number of tokens with `budget_tokens`. Does adaptive thinking allow it?**
No. That parameter has no place in adaptive thinking. For older code that sets a fixed budget, the extended thinking migration guide gives the steps.

**2. Which control should come first for more or less thinking: effort or a prompt instruction?**
Effort, the level (`low` through `max`) that changes how often and how deeply Claude thinks. Its levels are calibrated, and prompt instructions vary in effect with their precise wording.

**3. A prompt instruction about thinking made no difference. What next?**
Rephrase it more directly.

**4. Name the platforms among the Claude API, the AWS options and Google Cloud (Anthropic managed) that offer adaptive thinking in Managed Agents.**
The Claude API, Claude Platform on AWS, and Claude Models on Google Cloud (Anthropic managed). Each also offers it in the Messages API. Amazon Bedrock and Amazon Bedrock (bedrock-runtime) list the Messages API alone.

**5. Is Claude Mythos 5.1 listed for adaptive thinking on Claude Platform on AWS?**
It is not, and neither is any other Mythos model. That platform lists Claude Haiku 5.5; Sonnet 4.6, 5, 5.5 and 5.6; Opus 4.6, 4.7, 4.8, 5, 5.5 and 5.6; and Fable 5, 5.1 and 5.2.

**6. Does that list change between the Messages API and Managed Agents?**
No. Both APIs have the same models on Claude Platform on AWS.